**Migration plan: moving Claude Console admin work from a key to `org:admin` tokens**

*Starting point.* One Console Admin API key, a stored secret that belongs to our Claude Console organization, is shared by four consumers. We want to use the other organization-wide credential where it fits: a token with the `org:admin` scope. Such a token is short-lived and acts as a person or a service account.

| Consumer | Outcome | Reason |
| --- | --- | --- |
| Engineers making changes from a terminal | Move to a token | A person at a terminal is one of the token's intended users |
| Pipeline job on a platform with an identity provider | Move to a token | Automated jobs with an identity provider fit the token |
| Scheduled script on a server with no identity provider | Keep a key | A job with no identity provider fits the key |
| Vendor tool with a single "key" field | Keep a key | Tools that take only a key need one |

*What the migrated consumers gain.* Managing service accounts and federation is possible only with an `org:admin` token. Sensitive actions, such as inviting members, are also limited to tokens by default.

*What they lose.* The Compliance API's Activity Feed, which lists organization-wide activity events, is readable with a Console Admin API key and not with a token. Before moving the pipeline job, confirm that none of its steps queries the feed. Any step that does must stay on a key.

*What doesn't change.* Neither credential sends messages. An Admin API key can't call Claude, and a token whose only scope is `org:admin` can't either, so steps that call the Messages API keep their own credential.